`/effort` and `--effort` set the session's effort level in Claude Code, and that level reaches a subagent only as a last resort. It applies when the subagent runs on the main conversation's model and nothing else supplies a level: no `effort` field or parameter, no `CLAUDE_CODE_EFFORT_LEVEL`, no `effort` from a spawning subagent or the current turn, and no `CLAUDE_CODE_SUBAGENT_EFFORT`. A subagent on another model doesn't get the session level, so its `effort` field is the way to choose one. This fallback describes subagents other than forks, forked skills, and teammates.